Reducing bounces while keeping more valid contacts is the stated goal of one plugin in the Claude marketplace on claude.com. Its listing says it does this by verifying an email list before any outreach goes out, and that catch-all domains are covered too. The plugin making this claim is called AgentsVerify.